One item that can be skipped while auditing shell scripts for `ant` CLI v2 (Claude API version `2026-10-21`) is the resource type on the beta command that adds a resource to a session. Only one value, `file`, is possible, so the CLI supplies it automatically. A script that spells the value out continues to run unedited, and a new script may omit it. The command is `ant beta:sessions:resources add`, and the now-optional flag is `--type`.